The client ID below identifies the Claude Console app of Claude Models on Google Cloud (Anthropic managed) in the Google Admin console:

```text
713353885684-ipfv4m15r2hpjl35kb76napu1lghk3mc.apps.googleusercontent.com
```

An administrator configuring the app enters this value, clicks **Search**, and picks the app from the results. That administrator needs the **Service Settings** privilege. Once the app is allowed, the change can take up to 24 hours to take effect.